**Two JWTs, two files**

A Linked billing integration (beta, Claude API) handles two JWTs whose audiences usually differ. One authenticates SDK and CLI code through federation; the other, the client assertion, goes with requests to `auth.claude.com`. Storing them separately keeps each token with its own audience, as in these example paths:

```bash
export ANTHROPIC_IDENTITY_TOKEN_FILE=/path/to/federation.jwt
export CLIENT_ASSERTION_FILE=/path/to/assertion.jwt
```

Because the client assertion rotates, a value loaded once at startup isn't reused: each request gets a fresh read of the file in `CLIENT_ASSERTION_FILE`.